**`claude plugin disable` and `claude plugin enable` with dependencies**

`claude plugin disable` and `claude plugin enable` began enforcing plugin dependencies in Claude Code 2.1.143 (May 15, 2026). The disable command refused to proceed when another enabled plugin depended on the target, and it printed a copy-pasteable disable-chain hint. The enable command force-enabled transitive dependencies, meaning the plugins that the target needs directly and those needed further down the chain.